`uploadVODtFile` is the operation ID, spelled exactly that way, of the file upload endpoint in the Zoom Video Management API. Its summary is "Upload file for video management", and it is a POST request. In the Video Management reference of the Zoom plugin for Claude, it is the only operation under the files tag, whose name is written in lowercase.

```
POST /video_management/files   uploadVODtFile
```